The `page` cursor scheme of the Claude API has five names, split by where they appear. Three are query parameters that the client sends: `limit`, `page`, and `order`. Two are fields that the response returns: `next_page` and `prev_page`. A `null` in `next_page` means that no more results remain. A `null` in `prev_page` marks the first page, and that field is returned by one endpoint only, `GET /v1/sessions` in the beta Sessions API. The `order` parameter applies on list endpoints that support sorting.